**A shared helper that sets two outcome flags**

Marcus maintains an invoicing agent. His helper for building tool results always writes `is_error`, true or false. He is now adding background PDF generation and plans to add a progress field beside that flag.

That progress field is `status`, used by async tools on the Claude API, with the values `running`, `completed` and `failed`. A `tool_result` block can't carry both `status` and `is_error`, and the values make no difference. Pairing `status: "running"` with a false `is_error` is ruled out, as is pairing `failed` with `is_error: true`.

Marcus should have the helper emit at most one of the two. `status: "failed"` already means the same as `is_error: true`:

```json
{
  "type": "tool_result",
  "tool_use_id": "toolu_01",
  "content": "PDF generation failed: template not found.",
  "status": "failed"
}
```